In spring 2025 a librarian evaluating Claude's Research feature asked whether the launch version was the finished product, or whether it would reach more kinds of material and dig deeper. Anthropic addressed this in its April 15, 2025 announcement, which launched Research in early beta along with the Google Workspace integration. The company called the release "just the beginning of updates to make Claude an even better collaborator." It said that in the coming weeks it would expand the range of content sources available to Claude and Claude's ability to do research in more depth. This was a statement of Anthropic's plans as of that date.